**Glossary: what lives in and around an EFS bucket on Google Cloud**

These terms come up when you set up customer-owned storage on Google Cloud Storage for Enterprise Frontier Safeguards (EFS), which is in beta.

**Customer-owned storage.** The EFS feature that keeps a workspace's Sealed Safety Data in a bucket in your own cloud account.

**`customer-bucket-setup-gcs.tf`.** The Terraform setup file that you download from the Claude Console. Applying it produces the bucket, the key that encrypts it, custom roles, and the grants that Anthropic's accounts need. It also gets the bucket ready for Transcripts and Safety Cases.

**Bucket key.** A Cloud KMS key with the `HSM` protection level. The setup file creates it together with the bucket.

**Cloud Storage service agent.** An account that belongs to your own project and uses the bucket key. Its address is `service-123456789012@gs-project-accounts.iam.gserviceaccount.com`, with your project's number replacing the digits. If domain-restricted sharing is on, this account has to be allowed along with Anthropic's seven accounts.

**Lifecycle rules.** Rules on the bucket itself that expire Sealed Safety Data. An object is deleted after it's 28 days old, and permanent removal follows at least a day later.

**Transcripts and Safety Case files.** Files that the bucket can hold and that aren't sealed. Whoever downloads one can read it.

**Viewer, Editor, Owner.** Project roles that reach every bucket in the project. Viewer is enough to download the objects, Transcripts and Safety Case files included. Editor and Owner can additionally change or delete them. Put more than one Anthropic organization on a single project only if you accept that access.